**Which team pays when a developer belongs to two**

At a logistics firm, Priya administers the Claude apps gateway, the service through which the firm's developers reach Claude under spend limits. Each group there has a pooled budget, one amount shared by its members. A new hire works for both the mobile group and the platform group, and the two leads disagree about whose budget his usage should draw down first.

Priya can settle this in the gateway's configuration. Claude Code 2.1.319 (November 6, 2026) added two settings to the Claude apps gateway for it:

- `admin.pooled_conflict_rule`
- `admin.pooled_priority_order`

They set which pooled group budget pays first for a developer who is in several groups. With them, the new hire can stay in both groups, and the order of payment becomes a choice that Priya makes as the admin.